**Decision Guide: Does the Zoom Plugin's Multi-Platform Native Flow Fit Your Project?**

The partner-built Zoom plugin for Claude, found in the GitHub repository anthropics/knowledge-work-plugins, includes a use case called "Native Meeting SDK Multi-Platform Delivery." It covers the same embedded Zoom meeting capability delivered across native stacks (Android, iOS, macOS, Unreal), with behavior and auth patterns kept consistent. The use case names three situations it is meant for, and each can be asked as a question.

**Are you shipping a shared meeting feature set across multiple native clients?** If so, the flow fits. It has you validate the default UI join/start baseline on every platform first. Platform-specific custom UI features are added only once baseline parity has been reached.

**Do you need consistent auth/signature and role policy across platforms?** This is the second situation the flow serves. Its answer is to standardize server-side signing and role policy once, at the start.

**Do you need version-drift guardrails and staged rollout checks per platform?** The flow covers this third case as well. It calls for keeping a version matrix and for running upgrade checks on each platform before release.

All three questions concern work that spans more than one native platform. A team that answers yes to the first takes on a sequencing rule about custom UI. A yes to the second brings a single signing and role policy, and a yes to the third brings ongoing version upkeep for each platform separately.